A freelance developer named Tomás has agreed to add live meetings to a tutoring company's Mac application, and he needs to split the job into ordered milestones for his estimate. The Zoom plugin for Claude, kept in Anthropic's knowledge-work-plugins repository, supplies that order. Its macOS Lifecycle Workflow reference gives this core sequence for an app built on the Zoom Meeting SDK:

1. App startup and SDK initialization.
2. SDK auth callback success.
3. Join/start flow selection.
4. Meeting controller registration and in-meeting feature activation.
5. Leave/end handling.
6. SDK cleanup and process teardown.

Because the six steps run from the app's launch to the end of its process, Tomás can write one milestone for each. His estimate opens with initialization and authentication, moves through joining or starting a meeting and turning on in-meeting features, and closes with leaving or ending the meeting and cleaning up the SDK.